**When does a scheduled deployment check model support for async tools?**

*Our Claude Managed Agents scheduled deployment already has async tools enabled and it passed validation. I'm about to point it at a different agent. Is model support only verified the first time?*

It is verified again. For a scheduled deployment, the check that models support async tools (the feature that lets an agent work while tool calls run) happens at two moments: when you turn `async_tools` on, and when you change the agent while it is on. It's the same check used at session creation, covering the agent's model after any overrides and the model of each predefined agent that the agent lists. Confirm those models for the new agent before you make the swap.